Two Claude Console organizations can run the same member-invitation script with an API key and get different outcomes. In one, the key is blocked, which has been the default since January 7, 2027. In the other, it still works, because Anthropic enabled an exception for most organizations whose keys had recently taken such actions. That exception deserves an admin's review, as keys covered by it can manage admins too. Inviting members is one of the operations called sensitive actions, and the credential meant for them is an access token.